**If I tell the Claude API to refuse oversized images, do I have to work out the right size myself after a refusal?**

The error hands you the size. When an image block in a Messages request sets `"oversized_image": "error"` in `transformations` and would have been resized, the response is a 400 `invalid_request_error` stating both the image's dimensions and the largest ones that fit:

```text
messages.0.content.0: image dimensions 1920x1080 exceed the maximum image size of a model named on this request and would be downsized to 1456x819; scale the image to at most 1456x819 or set the image's oversized_image setting to "downsize"
```

In this case, scale the image to 1456×819 and send the request again. The reported target preserves your aspect ratio and is the largest such size that all models named on the request accept.